Different therapy classes bring different toxicities, so one dose modification table is tailored to the drug. Targeted therapy prompts rows for rash, diarrhea, hypertension, hand-foot syndrome and target-specific effects. With chemotherapy the rows are mucositis/stomatitis, ototoxicity, peripheral neuropathy and cardiotoxicity, the last with LVEF (left ventricular ejection fraction) thresholds. Immunotherapy needs immune-related dermatitis, hepatitis, pneumonitis, colitis/diarrhea and thyroid, pituitary or adrenal endocrinopathies, along with corticosteroid algorithms: prednisone 1-2 mg/kg/day, tapering and criteria for resuming. This is the intervention-specific toxicity table that the clinical-trial-protocol skill in anthropics/healthcare has Claude write.